"Your organization has disabled access to Zoom from the browser" is one of the errors that forum threads often report, along with "Your network connection has timed out" and "Joining meeting timeout". Two of these messages describe a timeout, and one describes a restriction set by the user's organization. The claim that they come up often in forums belongs to the Zoom plugin for Claude, whose Meeting SDK web reference groups all three under the title "Web: Joining Meeting Timeout / Browser Restriction".